Claude Managed Agents was introduced by Anthropic on April 8, 2026 as an answer to the cost of shipping a production agent. According to Anthropic, such an agent requires sandboxed code execution, checkpointing, credential management, scoped permissions and end-to-end tracing, which amounts to months of infrastructure work, and teams also had to rework their agent loops for every model upgrade. Anthropic claimed that Managed Agents takes teams from prototype to launch in days rather than months, getting to production 10x faster.